**Q: My custom log-parsing subagent has no use for our long CLAUDE.md. Can I launch it without those instructions?**

Yes. Set this in the subagent's frontmatter:

```yaml
omitClaudeMd: true
```

The same option can go in `--agents` JSON. Claude Code then starts that subagent without the user, project, and local CLAUDE.md files.

Managed policy files still load for such a subagent, unless its definition itself comes from managed settings, in which case it loads none at all. One more exception applies later in the run: when the subagent works with files in a subdirectory, that subdirectory's `CLAUDE.md` and matching path-scoped rules still load.